The `name()` method of `BetaToolUseBlock`, the beta type for a tool call in the Anthropic Java SDK, reports which tool Claude is calling. By default the value is the tool class's simple name converted to snake case, so a class `GetWeather` yields `get_weather` unless `@JsonTypeName` sets another name. A dispatcher checks the name first and parses the parameters afterwards:

```java
if (!"get_weather".equals(toolUseBlock.name())) {
    throw new IllegalArgumentException("Unknown tool: " + toolUseBlock.name());
}

GetWeather tool = toolUseBlock.input(GetWeather.class);
```